File mode `0600` marks the sensitive half of an Anthropic profile, the named configuration shared by the `ant` CLI and the Claude SDK. The SDK applies that mode when writing the secret file, `<config_dir>/credentials/<profile>.json`, where `<config_dir>` is the configuration directory. The other half contains nothing secret and can go into version control or a container image. That shareable file is `<config_dir>/configs/<profile>.json`.